The **tres-data-collection-commit** skill in the TRES Finance plugin for Claude Code has a default for users who are unsure which collection mode to choose. For first-time onboarding it recommends full data collection, which gathers transactions as well as current balances, over the balances-only mode. The reason given is that skipping transactions means the Tres Finance ledger will be empty even after the commit, the on-chain data collection run, succeeds.